Finding the right document, reasoning correctly about it, then returning the answer in the wrong format earns a Claude API agent the same 0 as never finding the document, if a single eval case demands all three skills. That is acceptable when only an overall figure is wanted. It gives no explanation of how two variants differ, though. For that diagnostic purpose, Claude Platform's eval health checklist calls for one capability per case.